**Glossary: pricing and access terms for the Claude API**

**Batch API.** A Claude API feature suited to tasks that are not time-sensitive, billed at a discount. The discount does not apply to Claude Managed Agents sessions, which are stateful and interactive and have no batch mode.

**Prompt caching.** A feature that reduces the cost of context repeated across requests. Tokens served from the cache are called cache reads, and their price varies by model: $0.20 per million tokens on Claude Opus 5.6, $0.10 on Claude Sonnet 5.6, and $1 on Claude Fable 5.

**Stacked discounts.** The result of using the Batch API and prompt caching on the same workload. A developer does not have to choose between them, because the two discounts combine and together save significantly compared with standard API calls.

**Included monthly API credits.** Credits for the Claude API that come with certain Claude plans, namely Max, Ultra, and Team. A plan holder claims them in order to use them.

**Trial.** Something the Claude API does not provide on a self-serve basis. An organization assessing the API for enterprise use can ask Anthropic's sales team about a trial through claude.com/contact-sales.

**Pricing support.** The email address support@anthropic.com, which accepts additional questions about Claude API pricing. A developer who is still unsure how a charge or discount works can send the question there. Requests about an enterprise trial go to the sales team.